Sofia's prototype of a study-buddy web app shows Claude's answer arriving word by word, but only in the server's console. The people using the browser page see none of that progress. She asks what should replace her print statement.

In a real application built on Amazon Bedrock's `converse_stream` function, the server typically sends each chunk to the frontend via WebSockets or Server-Sent Events, and the UI updates in real time to display the growing response. The Python loop that reads the stream keeps its shape. It iterates over `response["stream"]`, checks `if "contentBlockDelta" in event:` to find the events holding generated text, and reads the chunk from `event["contentBlockDelta"]["delta"]["text"]`. At the point where the prototype called `print(chunk, end="")`, Sofia's server forwards the chunk to the browser, which adds it to the text already on screen.